To wipe all metadata from a Claude Managed Agents session on Amazon Bedrock, list every existing key with a null value in the beta Update Session request, `POST /anthropic/v1/sessions/{session_id}`. For a session with the keys `foo` and `draft`:

```json
{"metadata": {"foo": null, "draft": null}}
```

Nulling the entire field is not a shortcut and has two possible outcomes: the null is ignored, or the call returns a 400 error with nothing saved. Either way the data remains, so avoid setting `metadata` itself to null.